**Code review: a hard-coded table of Claude tool use system prompt tokens (Python)**

The pull request estimates the system prompt that the Claude API adds automatically when a request provides at least one tool. Keys are display labels, and each pair holds the `auto`/`none` count followed by the `any`/`tool` count.

```python
TOOL_PROMPT = {
    "Opus 5.6": (285, None),   "Opus 5.5": (286, None),
    "Opus 5": (286, 406),      "Opus 4.8": (290, 410),
    "Opus 4.7": (675, 804),    "Opus 4.6": (497, 589),
    "Opus 4.5": (496, 588),    "Opus 4.1": (313, 315),
    "Opus 4": (313, 315),
    "Sonnet 5.6": (285, None), "Sonnet 5.5": (286, None),
    "Sonnet 5": (354, 474),    "Sonnet 4.6": (497, 589),
    "Sonnet 4.5": (496, 588),  "Sonnet 4": (313, 315),
    "Haiku 5.5": (286, 406),   "Haiku 4.5": (496, 588),
}

def overhead(model, choice):
    low, high = TOOL_PROMPT.get(model, (0, 0))
    return (high or 0) if choice in ("any", "tool") else low
```

**Comment 1 (approved).** The values match Anthropic's published counts, and `tool_choice` is grouped correctly.

**Comment 2 (blocking).** `high or 0` converts a missing value into zero. Opus 5.6, Opus 5.5, Sonnet 5.6 and Sonnet 5.5 have no `any`/`tool` count listed, and an unlisted count is not a count of zero. Raise an error instead.

**Comment 3 (blocking).** The `(0, 0)` default hides unknown models. Use token counting for them: it estimates a request's input tokens with its tools, and it works for models missing from the published table.

**Comment 4.** Add a check for requests without tools, where `none` adds 0 tokens.

**Comment 5.** Label the retired models. Opus 4 and Sonnet 4 remain on Claude Models on Google Cloud (Google managed), Opus 4.1 there and on Bedrock, and Sonnet 4.5 on Amazon Bedrock (bedrock-runtime).